**The Introduction to Claude Cowork course on Claude Academy**

Claude Academy, at academy.claude.com, hosts a course titled "Introduction to Claude Cowork". The course arranges its lessons in four groups and then ends with a short assessment section. In order, the groups are "Meet Claude Cowork", "Make Claude Cowork yours", "Use Claude wherever you work" and "Sharing and safety in Claude Cowork". The closing section is called "Check your understanding".

The opening group, "Meet Claude Cowork", is the starting point for a newcomer. Its four lessons move from explanation to practice: "What is Claude Cowork", "Setting up Claude Cowork", "What Claude Cowork can do for you" and "Hand Claude Cowork your first task". The sequence runs from what the product is, through setup and its capabilities, to giving it a piece of work.

The second group turns to customization, the third to using Claude in other places where people work, and the fourth to working safely and sharing with a team. A lesson named "Wrap up and next steps" is the last lesson before the assessment.

Assessment in this course is brief. "Check your understanding" holds one quiz, "Quiz on Claude Cowork", which Claude Academy labels "Quiz 1 of 1" and lists at 8 minutes. No other quiz appears among the lesson groups. The item that comes after the quiz is the completion badge, which is the final entry in the course outline.